**Team conventions: tool-stream code for Claude in Python**

These rules cover code that accumulates tool input by hand with the Anthropic Python SDK under fine-grained tool streaming. That mode is switched on per tool with `eager_input_streaming`, and it delivers input fragments that the server has not validated.

**Keep one string per content block.** Declare `tool_inputs: dict[int, str] = {}`, key it by `event.index`, and fill it inside `with client.messages.stream(...) as stream:` while looping over `for event in stream:`.

**Filter every branch.** Create an entry on `content_block_start` only when `event.content_block.type == "tool_use"`. Append `event.delta.partial_json` only when `event.delta.type == "input_json_delta"`. Parse on `content_block_stop` only if `event.index in tool_inputs`, and catch `json.JSONDecodeError`.

**Wrap input that fails to parse.** Plain text would be accepted, since a tool result's `content` need not be JSON. We use the one-key object `{"INVALID_JSON": "<the unparseable input you received>"}` anyway, for two reasons. It leaves Claude in no doubt that invalid JSON was received, and it preserves the raw input for whoever debugs the call.

**Serialize with the JSON library.** Concatenation breaks as soon as the bad input contains a quote or another special character.

```python
# Rejected in review
content = '{"INVALID_JSON": "' + raw_input + '"}'

# Accepted
content = json.dumps({"INVALID_JSON": raw_input})
```

**Send all four fields.** The finished block is flagged as an error, and its `content` is the serialized string:

```json
{"type": "tool_result", "tool_use_id": "toolu_01A09q90qw90lq917835lq9", "is_error": true, "content": "{\"INVALID_JSON\": \"<the unparseable input you received>\"}"}
```

**Exclude open strict calls.** When a strict tool call's block stays open, skip this reply and leave the call out of the next request.